A developer at a logistics firm with verified access to Claude Mythos 5 runs a nightly job that analyzes security alerts from warehouse systems. His cost spreadsheet holds only two numbers, $10 per million input tokens and $50 per million output tokens. It can't tell him what bulk submission or a reused prompt would cost, or how other models compare.

The Claude Platform Pricing page has the full price list, including batch discounts and prompt caching rates:

```
https://platform.claude.com/docs/en/about-claude/pricing
```

For Claude Mythos 5, Batch API requests are 50% off input and output. Prompt caching costs $12.50 per million tokens for a 5-minute cache write, $20 for a 1-hour cache write, and $1 for a cache read. Cache read pricing differs by model, so he should look up each candidate model on the Pricing page instead of copying the Mythos 5 figure.